Hannah, a QA tester, is reading the console output of a Claude-backed LlamaIndex agent and sees labelled lines scrolling past before any answer appears. She needs to know what a normal run looks like.

That output is the ReAct loop shown in the Claude Cookbook's LlamaIndex ReAct agent tutorial (March 2024, configured with Claude Opus 5.5). Each round has a Thought, an Action naming the tool, an Action Input holding the tool's keyword arguments, and an Observation carrying the tool's response. Rounds repeat until the agent can give an Answer.

In the tutorial's recorded run for "What is 20+(2*4)?", the agent first called `multiply` with a=2 and b=4 and observed 8. It then called `add` with a=20 and b=8 and observed 28. Finally it stated that it needed no more tools and answered 28.